**From hours of manual work to minutes**

Building a financial workbook, an executive deck and a report by hand is work measured in hours. The Claude Cookbook's October 15, 2025 notebook on financial applications says the same work shrinks to minutes, and it gives 2-3 minutes as the expected time for its three-document reporting pipeline on `claude-sonnet-5-5`. The notebook credits this simplification to Claude Skills, specifically the Excel, PowerPoint and PDF Skills.